**We trim the tool list for our smaller Claude model to keep it focused. Both lists are constants. When does that hurt preserved thinking?**

It hurts whenever one of the two models prefix-checks thinking blocks that the other produced. The prefix check asks whether the conversation before a replayed block is unchanged. If a block was produced under one tool list and is then checked under another, the check sees a change, and it makes no difference that each list is constant for its own model. A system prompt that varies by route breaks it the same way.

For any pair in which one model checks the other's blocks, send identical `system` and `tools` values to both. The break is reported under names such as `tool_set_changed`, `tool_schema_changed` or `system_rerendered`.